**An escape-room designer on a different model family**

The puzzle-drafting tool at an escape-room company calls `claude-fable-5-1` in a loop that its developer wrote. She wants hosted infrastructure to run that loop, but the sample code she found names `claude-opus-5-6`, and she suspects only Opus, Sonnet and Haiku models qualify.

Claude Managed Agents (beta, header `managed-agents-2026-04-01`) supports two more families:

- **Fable:** `claude-fable-5-2`, `claude-fable-5-1` and `claude-fable-5`
- **Mythos:** `claude-mythos-5-2`, `claude-mythos-5-1`, `claude-mythos-5` and `claude-mythos-preview`

Her model is on the list, so it can stay. The ID goes in the `model` field of the agent definition, shown here in Python with the built-in toolset:

```python
agent = client.beta.agents.create(
    name="Puzzle Drafter",
    model="claude-fable-5-1",
    tools=[{"type": "agent_toolset_20260401"}],
)
```

An agent that uses one of the four Mythos models sets its ID in the same field.